`"refusal"` appears as the `stop_reason` of a Messages API response when Claude Opus 5.6's safety classifiers decline the request. This Python check detects it:

```python
response = client.messages.create(...)

if response.stop_reason == "refusal":
    # Handle refusal appropriately
    pass
```

To classify the refusal, read `stop_details.category`, which gives the refusal category. Java and PHP name that field `stopDetails.category`, while C# and Go name it `StopDetails.Category`.